When a Smart Report drops out of the organization's default report list because someone archived it, the Compliance API feed at GET `/v1/compliance/activities` holds a record. The person responsible is either an organization admin or the report's delegate, that is, the member who ran it with permission covering a limited scope. The record names the report in `report_id`, using an ID like "insr_01HX...", and its type is `claude_insights_report_archived`.